Take a Claude Enterprise member who has used roughly $314.03 of a $500.00 monthly limit inherited from their seat tier. The Spend Limits API expresses the limit as `"amount": "50000"` with `"currency": "USD"` and `"period": "monthly"`, and the spend as `"period_to_date_spend": "31402.5"`. The inheritance appears in `source` as `{"type": "seat_tier", "seat_tier": "enterprise_standard"}`, next to a `spend_limit_id` like `spl_01XyZaBcDeFgHiJkLmNoPq`. All of this forms one row from `GET /v1/organizations/spend_limits/effective`.